Keep the secret in your own orchestrator when a Claude Managed Agents (beta) vault can't carry it, for instance in a self-hosted sandbox, where the `environment_variable` credential type is not yet supported. The orchestrator waits for an allowed `agent.custom_tool_use` event, performs the authenticated call, and returns the outcome as `user.custom_tool_result`. Because both events travel over one authenticated event stream, you open no public endpoint and the sandbox never sees the key. The feature that makes this possible is the custom tool.